Hannah's nightly job hands a Claude agent one long prompt with a cap on turns. On nights when the agent uses up its turns, the script dies with a traceback and her own logging never records why.

This is how a single-shot `query()` call behaves in the Python Agent SDK. A single-shot call passes one prompt and iterates the resulting stream. After it yields an error result, such as when the `max_turns` limit is hit, it raises an exception. The fix is to wrap the `async for` loop in `try`/`except Exception as error`:

```python
try:
    async for message in query(
        prompt=prompt,
        options=ClaudeAgentOptions(max_turns=20, permission_mode="acceptEdits"),
    ):
        ...
except Exception as error:
    print(f"Session ended with an error: {error}")
```

The error result reaches the loop first and the exception follows, so the handler around the loop is where Hannah's script reports that the session ended.